**Session idle timeout** is a setting on the **Config** page of the Claude for Government admin portal that decides how long a member can stay inactive before being signed out. It applies to all products. Accepted values run from 15 minutes to 40,320 minutes (28 days), and the default is 720 minutes (12 hours). An organization or a directory group can only shorten the tenant's value. When the tenant has set no value, they can only shorten the default.